**I'm an engineering manager, and I've only ever pasted coding questions into Claude chat. Anthropic's Claude Code Level 1 workshop would still suit me, right?**

Yes, on both counts. Anthropic lists engineering managers among the intended attendees of "Claude Code, Level 1: From Ticket to Pull Request", along with software engineers, tech leads and directors across platform, product, infrastructure and developer experience. The workshop is also meant for people who are new to Claude Code or who have only used Claude in chat for coding questions. A further group Anthropic names is engineers who ship in codebases they didn't write, which matches the exercise: a real ticket on a fintech merchant console attendees have never seen.